**Questions administrators ask about blocked users on Claude Enterprise**

**Our billing lead isn't an Owner. Can she get usage running again?**
She can if she has a custom role with the Billing permission set to "Can manage". That role, along with Owners and Primary Owners, makes up the group able to take the steps that resume usage on a Claude Enterprise plan.

**We're self-serve and everything stopped. Where do I go?**
Open Organization settings > Usage. On a self-serve Enterprise plan, all members draw on one credit balance. Buy additional credits if that balance has run out, or raise the spend limit (the cap on spending) if a limit was what stopped the work.

**We bought through AWS Marketplace and I can't increase the organization spend limit. Why?**
New organizations on AWS Marketplace plans may not be able to raise or remove that limit yet, though they can reduce it. A higher limit is requested from support. Select your name, choose "Help," and then choose "Get help."

**We're about to leave Standard and Premium seats. Could the change itself block people?**
It could if your limits are low. Standard and Premium are the legacy seats of seat-based Enterprise plans, where usage credits cover work beyond a seat's included limits. Once an organization is on the single Enterprise seat, its spend limits count all usage and no longer just usage credits, so a small number can be reached quickly. Before moving, review the organization, group, and individual limits in Organization settings > Usage.